Multi-step document projects in medical writing, clinical operations, regulatory and medical affairs can draw on local files as well as connected systems like Benchling, Veeva, Microsoft 365 and PubMed. Anthropic's Claude Science product guide points these life sciences teams to a desktop application in which Claude works across both the files and the systems to finish the project. The application is Claude Cowork, and the place it runs is the Claude desktop app.